**Q: I'm behind a corporate proxy and hit SSL certificate errors in Claude Code that I can't make sense of. Separately, creating a cloud session sometimes fails. Do the messages ever say what to fix?**

Version 2.1.273 of Claude Code made both kinds of error more specific. In-session SSL certificate and proxy connection errors were improved to name the error code and what to fix. One example is pointing you to `NODE_EXTRA_CA_CERTS` when the cause is an untrusted corporate CA (certificate authority).

For cloud sessions, the improved error covers one particular cause: the session can't be created because your Claude login expired or was revoked. In that case the message tells you to run `/login`.